"Can I trust these numbers?" a nonprofit's fundraising lead asks after inheriting a donations export from a departed colleague. She wants a systematic way to judge the file before building a board report on it. The `/explore-data` skill, from the data analyst plugin in Anthropic's knowledge-work-plugins repository, includes a Quality Assessment Framework that Claude applies when identifying data quality issues. It covers four areas. The completeness score rates each column by how much of it is non-null. Consistency checks look for mismatched formats, broken references and violated business rules. Accuracy indicators are red flags such as placeholder or impossible values. The timeliness assessment asks how current the table is and whether its time series has gaps. The skill notes that its quality flags are heuristic: not every flag is a real problem, but each is worth a quick look.